# Design note: a session picker with a rename action (Python Agent SDK)

This note covers a small terminal tool, written with the Python Agent SDK (`claude_agent_sdk`), that lists a project's recent sessions and lets a developer retitle one.

**Ordering.** The tool does no sorting of its own. `list_sessions()` already returns results by `last_modified` descending, so the newest session is first. The base listing shows ten:

```python
from claude_agent_sdk import list_sessions

for session in list_sessions(directory="/path/to/project", limit=10):
    print(f"{session.summary} ({session.session_id})")
```

An "all projects" view is the same call with `directory` left out.

**Detail view.** Four properties of `SDKSessionInfo`, the metadata object in that list, help a developer recognize a session, and each may be `None`. `first_prompt` shows the first meaningful thing the user asked. `cwd` gives the working directory, which matters most in the all-projects view. `tag` shows the label a user set through `tag_session()`. The column for `git_branch` is headed "final branch", since the value is the Git branch at the end of the session.

**Rename shortcut.** One command retitles the newest session so that it is easier to find later:

```python
from claude_agent_sdk import list_sessions, rename_session

sessions = list_sessions(directory="/path/to/project", limit=1)
if sessions:
    rename_session(sessions[0].session_id, "Refactor auth module")
```

The tool then reads the sessions again, because the new title appears in `custom_title` on subsequent reads.

**Failure handling.** `rename_session()` has two exception types, and the tool reports them differently. `ValueError` means bad input: either an ID that is not a valid UUID, or a title with nothing left after whitespace is stripped. The tool asks for new input in that case. `FileNotFoundError` means the session could not be found, and the tool reloads its list.